Two brothers run a young logistics software company and disagree about where they stand. One thinks the first version of the product is finished and it is time to go public with it. The other thinks they have skipped steps. They need a shared way to judge when one phase ends and the next begins.

"The founder's playbook," which Anthropic published on May 14, 2026, is organized around that question. It remaps the four core stages of the startup lifecycle for what is possible in 2026. The stages are Idea, MVP (minimum viable product), Launch, and Scale. For each one, the playbook gives the goals, the exit criteria, the common failure modes, and AI-powered exercises that work at that stage. The brothers can compare their product against the MVP stage's exit criteria and review its common failure modes before moving on to Launch.